**Q: Odd one. Our first GitLab token worked everywhere in Claude Tag straight away, but I added a second one today and no channel seems to use it. Did the save fail?**

What you describe is the expected behavior, because first and later tokens have opposite defaults. The first GitLab token added from the **Claude's connectors** tab in Claude Tag is on in every workspace and channel as soon as it is saved. Any later token starts off everywhere. To put your second token to use, open GitLab's page in the Claude Tag settings and pick its places under **Assign access**. Until you do that, it stays off.